**Metric and mask functions in qc_core.py**

`qc_core.py`, a module of the single-cell-rna-qc skill in Anthropic's Bio-Research plugin (anthropics/knowledge-work-plugins), includes these signatures, where `adata` is the AnnData object:

```python
calculate_qc_metrics(adata, mt_pattern, ribo_pattern, hb_pattern, inplace=True)
detect_outliers_mad(adata, metric, n_mads, verbose=True)
apply_hard_threshold(adata, metric, threshold, operator='>', verbose=True)
```

The first calculates QC metrics and annotates `adata`. The second detects outliers by MAD (median absolute deviation), the third applies hard cutoffs, and both of them return a boolean mask.